A paralegal's notes for a dispute over defective tile say only "three lots delivered." Nobody has confirmed whether the contract called for separate deliveries or the shipper split one order.

The `/demand-draft` skill in the litigation-legal plugin of Anthropic's claude-for-legal repository tells Claude not to silently assert that U.C.C. § 2-612, on installment contracts, applies. The draft carries this flag:

`[VERIFY: is this an installment contract under § 2-612, or a single-delivery contract split into lots by shipping convenience?]`

For a multi-lot goods breach letter, the skill cites § 2-612 as the primary framework, not § 2-601 (perfect tender). It cites § 2-711 and § 2-712 (cover) as remedies flowing from breach, while stating the breach standard in § 2-612 terms. A `[SIGNER NOTE:]` block above the draft says the two sections have materially different breach standards and asks the signer to confirm, before sending, that the delivery structure supports installment-contract characterization.